Replacing many separate carrier accounts with "one simple conversation" is what one shipping plugin for Claude claims to do in its Claude marketplace listing. The offer is not limited to store owners, since the listing also includes anyone who only has a package to send. Shippo is the plugin described in these terms.